**Q: When does Claude Code actually build its system prompt? Is it rebuilt for every message I send?**

No, not by default. Claude Code assembles the system prompt one time, when a conversation sends its first request. Text from system prompt flags such as `--system-prompt` or `--append-system-prompt` is applied at that moment, and the finished prompt is recorded in the session.

```bash
claude --append-system-prompt "Always use TypeScript"
```

Here the first request combines the default prompt with your TypeScript rule, and later requests reuse that recorded version until the conversation is compacted. The exceptions include passing `--system-prompt-snapshot off`, which rebuilds the prompt per request, and bare mode (`--bare`) outside cloud sessions, where recording is off unless you pass `--system-prompt-snapshot on`. Before v2.1.265, using a system prompt flag also disabled recording unless you passed `--system-prompt-snapshot on`.